An old release of self-hosted Claude Managed Agents can refuse your database because of a setting that no longer appears in your configuration. For 0.18.0 and earlier, what counts is history: whether there was a time when every server in the deployment had the setting simultaneously. That setting is `skills.store`. If all servers had it together, removing it afterward won't make those releases accept the database, and a restore is the rollback method that applies.